**`CLAUDE_CODE_DISABLE_NONESSENTIAL_TRAFFIC` is not a substitute for managed keys**

`CLAUDE_CODE_DISABLE_NONESSENTIAL_TRAFFIC` is a Claude Code variable that turns off some of the features an administrator might restrict for sessions going through an LLM gateway. It shouldn't replace the managed settings keys meant for restricting those features. The variable reaches only some of them, it has the side effect of turning off the auto-updater, and WebFetch stays on while it is set. For Claude Code gateway sessions, put the feature-restricting keys in the managed settings file instead.